**Receiving data from another instance of a Zoom app**

When one instance of a Zoom app gets a message from a connected instance, the content is in `event.payload` and is turned into data with `JSON.parse(event.payload)`. The Zoom Apps SDK delivers such messages through `onMessage`. To learn that another instance has connected in the first place, the app listens for the other communication event, `onConnect`.

```javascript
zoomSdk.addEventListener('onMessage', (event) => {
  const data = JSON.parse(event.payload);
});

zoomSdk.addEventListener('onConnect', (event) => {
  console.log('Other instance connected');
});
```